A developer at a video-tools company gives an agent async tools for long processing steps. She notices that, once the spending limit is hit, no further tool calls start, yet the cost figure keeps creeping up for a while.

Both observations match how a session budget works with async tools in Claude Managed Agents (beta, header `managed-agents-2026-04-01`). The budget is a hard cap on list cost, the session's spend priced at public list rates, and it is checked before each model request. In a session with async tools, the platform checks it before each tool call too, so new calls don't run after the cap is reached.

Work that is already open is a different matter: it can keep adding to list cost until it ends, and that includes a call she allows at the cap. Her `max_list_cost` should leave room for this.